**The "Practical Policy" for Zoom Contact Center SDK versions**

The "Practical Policy" is a three-part recommendation in the Contact Center versioning reference of the partner-built Zoom plugin, a Claude plugin for planning, building and debugging Zoom integrations. First, the SDK version should be tracked in runtime telemetry, meaning the data an application reports while it runs. Second, upgrades should follow a scheduled cadence. Third, critical flows should be validated on every release. The plugin is published in Anthropic's knowledge-work-plugins GitHub repository.